A corporate marketing manager wants her CEO's view on a new regulation published while people are still discussing it, but her usual approval cycle runs for weeks.

According to Anthropic's Pressmaster case study, that cycle of scheduling executive interviews, gathering input, drafting, revising and approving could take one to two months, and Pressmaster, a platform built on Claude, cut it to same-day turnaround for executive thought leadership. Marketing teams interview leadership, generate a first draft and send it for approval in a single motion. That pace lets them respond to policy changes, market shifts and industry developments as they happen. CEO Raoul Plickat said of the old timeline, "Companies need to respond in real time."